**Runbook: verifying a new Claude Tag AWS role connection**

Use this after connecting an IAM role on the **Federated agent access** page.

*Choose the right place.* An AWS role is a federated connection, and federated connections function only in agent sessions, such as a Slack channel. A personal session, such as a direct message with `@Claude`, can't run this test. Pick a channel where the connection applies and start a new thread, because new threads pick up the connection without any action. In a thread that was already running, ask Claude to use AWS. If it still can't, send `@Claude !restart` there to continue from a fresh session with your organization's current configuration.

*Allow the STS host for now.* The check is Claude's own request to `sts.amazonaws.com`, so that host must be in the connection's **Allowed hosts**. The role needs no permissions policy for this call.

*Send the prompt.*

```text
@Claude Connectivity check for this channel's AWS connection. Please run exactly:

curl -sS -o /tmp/resp.txt -w '%{http_code}' 'https://sts.amazonaws.com/?Action=GetCallerIdentity&Version=2011-06-15'

and tell me the HTTP status code it prints and, only if it is not 200, the first 200 characters of /tmp/resp.txt.
```

A 200 confirms that the sign-in worked.

*Confirm in CloudTrail.* Wait a few minutes, then search the US East (N. Virginia) region or a multi-region trail for an `AssumeRoleWithWebIdentity` event on your role with an identity provider naming `identity.anthropic.com/agents`. Two events may represent one sign-in: Claude first tries `sts.us-east-1.amazonaws.com`, and if that endpoint refuses or stays silent it can try the global `sts.amazonaws.com`.

*Clean up.* Take `sts.amazonaws.com` out of **Allowed hosts** once the check passes. As long as it remains, Claude can send any STS request signed with the role's credentials.